The founder of a small therapeutics startup has staked her plan on a single target. If that one guess is wrong, the program has nowhere to go, and she wants better odds.

One mitigation strategy in the risk assessment skill of Anthropic's Bio-Research plugin fits her case: the "Multiple Candidates Approach". It asks whether several candidates can be tested in parallel to increase the likelihood of success. The skill gives three substitutions. A lab testing one kinase tests a panel of 10 kinases instead. A team building one engineered organism builds and tests a library. A group pursuing one therapeutic target pursues 3 related targets.

The third substitution is hers: she would carry 3 related targets forward together. The skill lists "Multiple Candidates" among the green lights of a risk profile, meaning the project can succeed with several different outcomes.